**Marking a file as meant for the user in MCP**

Suppose a Model Context Protocol (MCP) server on the 2026-07-28 schema exposes a Markdown README intended for the user, rates it 0.8 on a scale where 1 means most important and 0 least important, and records its last change at 15:00:58 UTC on 12 January 2025. Those three values are grouped under `annotations`, beside the file's URI, name, title and MIME type. The whole object is a `Resource`:

```json
{"uri": "file:///project/README.md", "name": "README.md", "title": "Project Documentation", "mimeType": "text/markdown", "annotations": {"audience": ["user"], "priority": 0.8, "lastModified": "2025-01-12T15:00:58Z"}}
```